Background subagents in Claude Code used to be reported as failed after an exit. Version 2.1.198 brought them under the exit handoff, so they picked up from their transcript on the next wake. The same release of the research-preview agent view feature gave a person who quits while work is in progress another choice: `Move to background and exit`, shown in the exit dialog titled `Background work is running`.